A Pro, Max or Ultra subscriber who sees a dollar amount in Claude Code should not read it as money owed. That amount is the `Estimated cost` line, part of the Session block that `/usage` displays, and the block reports API token usage with API users in mind. For subscribers, the same `/usage` screen also carries plan usage bars, activity stats and a breakdown of usage.